Network access for a self-hosted Claude Managed Agents agent can begin at the minimum and change over time under a human-signed ceiling set for each kind of agent. As rules grow, get promoted or shrink, the prover in NVIDIA OpenShell decides each change. A kill switch, a ledger covering all policy decisions and a record of allowed and denied connections come with the design. It extends the `openshell/` demo by way of that demo's policy hook, and Anthropic's claude-quickstarts repository names it `openshell-policy/`.